Twelve Claude model IDs, across five families, share support for one batch workflow. Fable has `claude-fable-5-2`, `claude-fable-5-1` and `claude-fable-5`. Mythos has `claude-mythos-5-2`, `claude-mythos-5-1` and `claude-mythos-5`. Opus has `claude-opus-5-6`, `claude-opus-5-5` and `claude-opus-5`. Sonnet has `claude-sonnet-5-6` and `claude-sonnet-5-5`, and Haiku has `claude-haiku-5-5`. The workflow, which finds `refusal` results in a Message Batch and resends them to another model, is retrying refused batch requests.